# Design note: bundled skills for maintaining a project's Claude Code setup

Our repository carries configuration that shapes how Claude Code behaves, including `CLAUDE.md`, `.claude/settings.json`, and `REVIEW.md`. Three bundled skills help maintain it, and this note records which one we use for which job.

## General health: `/doctor`

`/doctor`, also reachable as `/checkup`, is a setup checkup. It diagnoses four kinds of problem: installation, settings, extensions, and `CLAUDE.md`. It proposes fixes, and Claude applies them after the person running it confirms. The subcommand `/doctor prompt-audit [path]` does a different job, auditing our instructions instead of running the checkup. It requires Claude Code v2.1.283 or later.

## Permission prompts: `/fewer-permission-prompts`

This skill scans your transcripts for common read-only Bash and MCP tool calls. It then adds a prioritized allowlist to the project's `.claude/settings.json`, which reduces permission prompts. The command takes no arguments.

## Review quality: `/eval-builder`

`/code-review` checks a diff for correctness bugs. To test it, we run `/eval-builder [question]`, which tries `/code-review` on the repository's past bugs and tunes `REVIEW.md` from the results. The same skill can test a Claude Approvals custom classifier instead. It has the most prerequisites of the three: a Claude subscription sign-in, Claude Code v2.1.346 or later, and feature-flag fetching.

## Summary of choices

| Concern | Skill |
|---|---|
| Broken install, settings, extension, or `CLAUDE.md` | `/doctor` |
| Too many prompts for read-only calls | `/fewer-permission-prompts` |
| Tuning `REVIEW.md` or testing a classifier | `/eval-builder` |